**No undo after deleting a chat through the API**

Nothing brings back a claude.ai chat once a Claude Enterprise organization has removed it by API call, and later list responses omit it. No grace period exists for reversing the action. Some related content can nonetheless remain, so an irreversible removal is not necessarily an exhaustive one. The chat behavior comes from the Compliance API's Delete chat endpoint, and the permanence applies to each successful delete in that API.